`claudeProcessWrapper` is a Claude Code VS Code extension setting that, when set, makes terminal and tab access unavailable: Claude can't see your terminal commands or open tabs from the chat panel. The same access is unavailable on Amazon Bedrock and in other sessions that skip feature flags, which is the thing to check if you use a third-party provider or have turned off telemetry.